**Briefing: state of the long-horizon coding agent demo on 2026-02-26**

*Subject:* anthropics/riv2025-long-horizon-coding-agent-demo, built for the AWS re:Invent 2025 demo and no longer maintained. Everything below is as reported in the repository's CLAUDE.md on that date.

*Overall status.* The pipeline was described as fully operational from end to end.

*Trigger and execution.* Work began with a GitHub issue bearing a rocket reaction, which reached the agent by way of the issue-poller and agent-builder workflows. An AgentCore container then came up, cloned the repo and ran the Claude SDK against Bedrock. The agent's generated code landed as commits on the `agent-runtime` branch, pushed by a post-commit hook.

*Deployment.* Two workflows divided the job. One, deploy-preview, built the app and published it to CloudFront. The other, deploy-infrastructure, built shared/backend code, ran the CDK tests and deployed the stack.

*Visibility.* Python logging/OTEL made the agent subprocess's output visible in CloudWatch.

*Backend testing.* A fix recorded under issue #22 widened what the agent could run. Its security allowlist took in AWS data-plane commands: DynamoDB scan/query, CloudWatch logs and Lambda invoke. The CDK stack received IAM permissions named `AgentCoreBackendTestPolicy`, scoped to canopy-* resources, Canopy being the demo app. Prompts were given examples for all categories using backend-verify.cjs, a script that runs shell commands and writes result files, and both the initial and continuation messages in `claude_code.py` received verification guidance specific to each category.

*Outcome of the issue #22 run.* All 54 tests passed: 38 frontend, 7 infrastructure, 6 backend and 3 shared. Playwright variants accounted for 36 and backend-verify.cjs for 18, and the layers were built in the correct order of shared, infra, backend, frontend.